**Enrolling an end-user in a program through a Claude API action URL**

Enrollment in a program is an action that the beta user profiles feature of the Claude API defines for action URLs, the links that send a profile's end customer to the Verification Portal. The person who enrolls is the end-user represented by the user profile. This action is identified by the `type` value `"enroll_end_user"`, and the object that has `type: "enroll_end_user"` is named `BetaUserProfileEnrollEndUserAction`.